**`tool_addition` and `tool_removal` blocks**

The `tool_addition` block gives a Claude API conversation a new tool, and the `tool_removal` block takes one away, both without touching the top-level tool definitions. They travel in a system message inside `messages[]`, after the cached prefix, so the prompt cache survives. This is a beta feature: the request must carry either `mid-conversation-tool-changes-2026-07-01` or `inline-tools-2026-09-15` as its beta header. Supported models include Claude Opus 5.6, Claude Fable 5.2 and Claude Sonnet 5.6; Claude Sonnet 5 is excluded.